**A plain 3D scene or graphic is the default**

Ask Claude Opus 5.6 for a 3D scene, an artifact, or a webpage and the result stays simple unless the request calls for polish. In Anthropic's testing, even a simple prompt made a large difference: most visuals improved, illustrations and graphics especially. Expect considerably longer requests and roughly 15–40 percent more output tokens in exchange. To get the effect, add the following to the `user` message that asks for the work:

```text
Make visuals look better.
```